A read-only interface doesn't protect a mutable collection, because a caller can cast it back and change it. Two fixes are accepted in the Anthropic SDK for C#: the frozen collections its models use, or a wrapper such as the `ReadOnlyDictionary` found in `SseAggregator`. Bypassing the type system gets similar caution. Using `!`, casts around the compiler, `object`/reflection or raw JSON in place of typed models is sometimes needed, yet usually calls for restructuring, such as matching a pattern once and handing on the validated value. Both points are style notes in CLAUDE.md of anthropics/anthropic-sdk-csharp.